Enterprise Managed Auth, the Claude connector feature that connects an organization's users to an MCP server without per-user OAuth consent, is available on Claude Team and Enterprise plans. In the connector directory, support for it is shown selectively: Anthropic marks a listing as supporting Enterprise Managed Auth only when that listing is Verified.